Section 6.2.1, Acquisition and accountability, of the FDA Clinical Protocol Template in the anthropics/healthcare clinical-trial-protocol skill asks how the study intervention and control product will be provided to the investigator. It also asks how and by whom the intervention will be distributed, including participation of a drug repository or pharmacy, and for plans to dispose of expired product or return unused product. Detailed information may be provided in a manual of procedures (MOP) or a separate standard operating procedure (SOP).